**The Everywhere switch on a Claude Tag bundle**

**Everywhere** is one of the switches under **Where it applies** on a Claude Tag bundle, a named set of access such as connectors and allowed domains. Turning it on extends the bundle to other cloud sessions as well, such as those started at claude.ai/code, and to cloud sessions in Anthropic-hosted environments. The switch brings a limit for the self-hosted Agent Proxy (public beta): while **Everywhere** is on, you can't confine the bundle to the sessions of a single self-hosted environment.